**I assumed Claap just dumps call transcripts into Claude like any other meeting connector. Is that wrong?**

That is the approach Claap says it avoids. Claap records calls, syncs emails and labels every customer signal into structured AI fields, meaning labelled pieces of data drawn from those conversations. Its Claude marketplace listing argues that this lets Claude reason over the full sales context instead of a slice of it. The listing draws the contrast directly: "Most connectors hand Claude raw transcripts to wade through. Claap hands it answers." The comparison with other connectors is Claap's own characterisation.